"Can I see just the skills our own people made?" asks Mei, who leads a team building internal tools and is reviewing their work in Terraform. She does not want Anthropic's skills mixed into the list.

The `anthropic_skills` data source, which lists skills in the public beta Anthropic Terraform provider, filters by origin through its optional `source` argument, a String. When it is provided, only skills from the specified source come back. Setting it to `"custom"` returns only user-created skills, and setting it to `"anthropic"` returns only Anthropic-created skills. Mei needs the first:

```hcl
data "anthropic_skills" "ours" {
  source = "custom"
}

data "anthropic_skills" "published" {
  source = "anthropic"
}
```

The second block gives her the Anthropic-created skills as a separate list, should she want to compare the two.